**A friendly model name with the wrong window**

Bongani curates the model list for his agency's Claude apps gateway. He gave one entry an in-house name so designers and developers could pick it easily, and pointed it at a large-context model. A developer now reports that Claude Code doesn't give that entry the context window of the model behind it.

The entry is an alias in the `models` section of `gateway.yaml`, the admin-curated model list with per-upstream IDs, and its `upstream_model` points at the real model. Claude Code doesn't read `upstream_model` to size its context window. An alias that Claude Code doesn't recognize therefore doesn't pick up its model's window from that field.

Editing `upstream_model` won't fix the sizing. Bongani has to correct the window as a separate step, using Claude Code's procedure for correcting the window for a gateway or custom model ID.